Claude enabled the very small team at Base44 to build and maintain a much broader range of functionality than would otherwise have been feasible at that stage, according to Anthropic's case study. That functionality covered features, fixes and iterations. The case study lists this result as scalability of product development for Base44, an app-building platform for people who don't write code.